**Brand-new org, no webhooks registered yet. If I list organization webhook endpoints with the Anthropic Python SDK, will it throw?**

It won't, provided organization webhooks (beta on the Claude API) are turned on for your organization; otherwise requests return a `404`. With no endpoints, the API answers with an empty list, `{"data": [], "has_more": false}`, and the loop below prints nothing:

```python
client = anthropic.Anthropic()

endpoints = client.beta.organization.webhooks.list()

for endpoint in endpoints:
    print(endpoint.id, endpoint.state, endpoint.url)
```

Here the client uses an Admin API key from `ANTHROPIC_API_KEY`. Once endpoints exist, each item gives you its `id`, the `url` that receives events, and a `state` of `enabled` or `disabled`.